**Pointing at a plugin stored inside the marketplace**

When a plugin's files are in a directory of the Claude Code marketplace itself, the `marketplace.json` entry can give its location as a plain string. Claude Code resolves the string from the marketplace root, meaning the directory holding `.claude-plugin/`. Begin it with `./`; the prefix can be dropped for a bare name under `metadata.pluginRoot`. To name the root directory, write `"."` alone, as below. This form is the relative-path plugin source.

```json
{ "name": "my-plugin", "source": "." }
```